**A handover conversation about Access Transparency**

Priya was passing administration of her company's Claude organization to Tomas, and the talk reached Access Transparency, which records views of covered content by Anthropic employees.

"How did we get it?" Tomas asked.

"I contacted our Anthropic account representative," Priya said. "Anthropic confirmed that we were eligible and enabled it at the organization level. Companies with Enterprise Frontier Safeguards or Enterprise Data Controls skip that request. For them it switches on automatically for a workspace when they take certain steps there, on Claude Platform, Claude Platform on AWS and Claude Models on Google Cloud (Anthropic managed)."

"Is there a separate key to look after?"

"No. The `anthropic_access` activities land in the Compliance API Activity Feed, and our existing Compliance Access Key reads them. No new endpoint was involved, and the audit, export and SIEM integrations kept applying. Had the Compliance API been off, we would have needed to turn it on and create a key."

Tomas checked his notes. "You mentioned Google Cloud. One team uses Claude there."

"Find out which variant. Claude Models on Google Cloud (Google managed) is partner-operated, like Amazon Bedrock, and Access Transparency covers neither. For those two, you go to the platform's own transparency controls."

"And the claude.ai seats that sales uses?"

"Out of scope. Claude for Enterprise and Claude Apps aren't covered, and that group includes claude.ai Enterprise seats, Claude for Work, Cowork and Claude in Chrome. The same goes for anyone on a consumer plan, whether it's Free, Pro, Max or Ultra."